**Q: Verbose logs for Zoom in the browser. How?**

It depends on which web SDK you are running. The "SDK Logs & Troubleshooting" reference in the Zoom plugin for Claude, part of Anthropic's knowledge-work-plugins repository, gives one call for the Zoom Web SDK and another for the Video SDK on web:

```javascript
// Enable verbose logging
ZoomMtg.setLogLevel('verbose');

// Or for Video SDK
client.init('en-US', 'CDN', { debug: true });
```

With the Web SDK you set the log level to `'verbose'` through `ZoomMtg.setLogLevel`. With the Video SDK you pass `{ debug: true }` as the third argument to `client.init`, after `'en-US'` and `'CDN'`.